The worked SaaS example for the contract-review skill in Anthropic's Small Business plugin arranges its output in seven parts. A short contract summary comes first. Red flags follow, labeled "push back before signing," and then yellow flags, labeled "negotiate if possible." After those come green key terms to note, a negotiation playbook table, and a disclaimer that the review is not legal advice. The last part is a note about an exported redline DOCX, a Word document showing the suggested changes.